**Aren't Claude plugins just prompts? I figured there's nothing to review before adding one.**

Only part of a plugin is instructions. A Claude plugin's skills and commands are instructions that Claude follows, so that much of your picture is right. Its connectors do more: they reach outside services using the account you connect. Three kinds of component also run code:

- **Agents and hooks**, which can run commands on your computer in Claude Code and in Cowork sessions there
- **A local connector**, which runs a program on a machine
- **A mod**, which is code running inside Claude Code

On the plugins page in claude.ai or the Claude desktop app, you can select a listed plugin and read what it contains before selecting **Add**.